"Dignity-driven AI" is a term used by leaders of the National Domestic Workers Alliance, the organization behind Ask Aya, a support tool for domestic workers built on Claude. Ai-jen Poo, the alliance's co-founder and president, described its promise in Anthropic's customer case study as "technology built with workers, governed by workers, and connected to the trusted support systems that help some of the most vulnerable workers in our economy build dignity, security, and voice." Her description has three parts: who helps build the technology, who governs it, and what it connects to.